# Worked example: three clusters, one CA, for Claude Enterprise MCP tunnels

A platform team plans to deploy the tunnel stack for Claude Enterprise MCP tunnels on three clusters, using Helm. The team wants all three to share one certificate authority (CA), and the clusters have no access to `api.anthropic.com`.

**Ruling out the setup token.** Each constraint points away from it. A setup token doesn't allow clusters to share a CA, so sharing calls for the team's own certificates. A deployment that can't be given access to `api.anthropic.com` is also a case for its own certificates.

**Choosing between the remaining options.** That leaves "your own CA" and "your own server certificate." The team has no rule about where the CA key is kept and doesn't use `kubectl apply` or Kustomize, so nothing forces it to issue the server certificate for the stack's proxy. It picks "your own CA."

**Dividing the work.**

- The team creates the CA.
- An Owner or Primary Owner adds that CA in claude.ai.
- The CA key is in the deployment.
- The stack's setup component issues the server certificate and renews it.

**Listing what the stack needs.** Because an Owner adds the CA in claude.ai, the stack needs neither a setup token nor access to `api.anthropic.com`. A connect token is still required.

**Confirming availability.** An engineer asks whether bringing a CA narrows who can use the feature. It doesn't: your own certificates have the same availability as MCP tunnels.